Music and radio from connected music services, Sonos favorites, and Sonos playlists can all be started from within a Claude conversation. A user might ask for a radio station from a music service they have connected, or might instead pick something from their own Sonos favorites or playlists. These playback options are described in the Claude marketplace listing for the Sonos plugin, which controls a Sonos system directly from Claude.